**Thanking a donor for a specific gift**

After a donation arrives, or when a major gift needs acknowledgment, a user can ask Claude: "Draft a personalized thank-you email to Sarah Johnson for her recent $500 donation to the Building Fund campaign." Claude looks up the donor and the gift in Raiser's Edge NXT so that the message can mention the particular donation. Because the text is AI-generated, it should be checked before it is sent, particularly where sensitive donor data appears. The lookup and drafting rely on Claude's Blackbaud connector.